An engineer at a property management firm has written dozens of functions for Claude, and most conversations need only one or two. She would like the rarely used ones, such as the boiler inspection lookup, to stay out of the prompt until they are relevant.

The Claude beta Messages API offers `defer_loading`, an optional boolean on a custom tool. When it is true, the tool is not included in the initial system prompt. It is loaded only when tool search returns it through a `tool_reference`.

```json
{
  "name": "boiler_inspection_lookup",
  "defer_loading": true,
  "input_schema": {"type": "object"}
}
```

A `tool_reference` block identifies the tool by its `tool_name`, a string of 1 to 256 characters:

```json
{"type": "tool_reference", "tool_name": "boiler_inspection_lookup"}
```

Since tool search is the only route by which a deferred tool loads, her setup needs it.